# Design note: a social media video agent on the Claude API

**Purpose.** This design describes an agent that produces videos and posts them to social platforms. In an agent, Claude receives a goal plus tools and plans the steps itself.

**Tool set.** The best practice for agent design is to supply tools that Claude can combine in creative ways. Four such tools are proposed:

- `bash` gives access to FFMPEG for video processing.
- `generate_image` creates images from prompts.
- `text_to_speech` converts text to audio.
- `post_media` uploads content to social platforms.

**Interaction modes.** The same four tools support two styles of use. In the simple case, a user asks for a video, for example one about Python, and the agent creates and posts it. In the interactive case, the agent might first generate a sample image, ask the user whether it works, and start on the video once the user approves.

**Why not a fixed workflow.** A workflow is a rigid sequence of steps defined ahead of time. Adjusting course to a user's feedback and preferences would be difficult in that structure, whereas an agent can adapt its approach as the user responds. That adaptability is what makes agents powerful for dynamic, user-responsive applications.

**Benefits and risks.** An agent can be built once, checked to work reasonably well, and then deployed to solve a wide range of problems, which suits varied and unpredictable requests. The flexibility carries trade-offs in reliability and cost: finishing tasks reliably and economically is often harder with agents.